Anthropic's report on how researchers use Claude finds that four kinds of work account for about 80% of research sessions on Claude. The four are coming up with ideas, gathering data, analyzing data, and writing. Claude Academy's beta course AI Fluency for Scientists cites this figure to show that the ways scientists use AI cluster around a few kinds of work.